The only IT administrator at a growing software firm has to give sixty developers the same rules for their coding agent. The firm doesn't run a device management system, and visiting each laptop is out of the question.

Server managed settings in Claude Code fit this case. From one admin panel, an administrator sets three things for the whole organization: tool permissions, file access and MCP servers. No MDM (mobile device management) is required, so the administrator has nothing of that kind to set up first.

Developers may still add their own rules to Claude Code. The managed rules from the admin panel take precedence over those that developers add.